Hassan looks after workstations at a manufacturing plant. He deployed Claude Desktop on third-party (3P) with the offline installer variant, which includes the VM workspace bundle and the Claude CLI binary in the installer package. The firewall logs still show denied requests to `downloads.claude.ai`, and he wonders whether he shipped the wrong package.

The requests don't point to a wrong package. Besides those two components, `downloads.claude.ai` serves the Claude Code model catalog, which is signed picker metadata that the app polls every 5–15 minutes. Devices installed with the offline installer request the catalog too.

The model catalog isn't needed to run the app, so those denied requests don't stop the app from running on Hassan's workstations. Any machine at the plant that uses the standard installer is different: it must be allowed to reach `downloads.claude.ai`, whatever its settings are.